A caller who authenticates with a `gcloud` access token can record a heartbeat for a Claude self-hosted environment work item by posting an empty body (`Content-Length: 0`) to a URL under `locations/global` that names a project and a workspace. The version header and the `managed-agents-2026-04-01` beta header go with it:

```bash
curl https://claude.googleapis.com/v1/projects/$ANTHROPIC_GOOGLE_CLOUD_PROJECT/locations/global/workspaces/$ANTHROPIC_GOOGLE_CLOUD_WORKSPACE_ID/invoke/v1/environments/$ENVIRONMENT_ID/work/$WORK_ID/heartbeat \
    -X POST \
    -H 'Content-Length: 0' \
    -H 'anthropic-version: 2026-10-21' \
    -H 'anthropic-beta: managed-agents-2026-04-01' \
    -H "Authorization: Bearer $(gcloud auth application-default print-access-token)"
```

That request is the Google Cloud (Anthropic managed) form of the beta Record Heartbeat endpoint.